A sales report prepared for AI might list "Customer A" and "Vendor X" where real names used to be, with all contact information deleted. Exact figures come out too, but only when the task doesn't need them. These edits are made to a copy of the document. Claude Academy's AI Fluency for Small Businesses course recommends this preparation under the takeaway "strip what isn't needed," meaning that identifying details are removed before data is shared with an AI tool.